Ahmed is a contractor finishing a plugin for a client's booking product. To save the client a step, he plans to submit it to Anthropic's directory from his own paid claude.ai account and let the client take over afterward.

He should stop before doing that. A listing in the directory, the catalog of plugins and connectors people browse inside Claude, belongs to the organization it was submitted from. For a plugin bundle, meaning a plugin folder submitted from a GitHub repository, order matters as well. Whichever organization first submits a given repository folder holds that listing, and the developer portal turns away a second organization that submits the same folder. If Ahmed went first, the client's own submission of that folder would be refused. The submission should come from the organization meant to own the listing long term, which here is the client's.